**Should I write my own retry and streaming wrapper around the Claude API?**

*I've been hand-rolling HTTP clients for years and was about to do it again.*

Check the official client SDKs first. Anthropic ships them for the Claude API with streaming, retries and error handling already built in. They cover many popular languages, including Python, TypeScript, C#, Go, Java, PHP and Ruby. A Rust SDK exists as well, though it is in beta, so weigh that status if Rust is your stack. When your service is written in one of these languages, the SDK supplies the three pieces you were planning to build by hand.